**INC-2023.md in the anthropics/oncall-kit test fixtures**

`test-fixtures/corpus/threads/INC-2023.md` is a sample incident thread in the anthropics/oncall-kit GitHub repository, part of its test-fixture corpus of incident threads. Its heading marks it "FICTIONAL — test fixture" and dates it 2026-05-21. An alerts bot reports `runner-capacity` firing at 02:24, and the fictional responder Dan Kovac picks it up. Kovac investigates with `runner.available` by pool, autoscaler logs and a command marked read-only:

```
kubectl get nodes | grep NotReady
```

After checking node image and driver versions against last known good, Kovac names the root cause as "node pool exhausted during release week", scales the pool, and resolves at +28m with metrics back to baseline.